A head of HR reading an early outline of her company's AI rules notices what is missing: what to do when something goes wrong, what follows a breach of the rules, who keeps the document current, and what its terms mean. The last four items on the checklist of the policy-starter skill, in the ai-governance-legal plugin of Anthropic's claude-for-legal repository, match those gaps.

Incidents and reporting covers what counts as an AI incident, how to report it and who handles it. Enforcement covers what happens when the policy is violated, with a link to the disciplinary framework. Review cadence and ownership covers how often the policy is updated, who owns updates and how changes are communicated. The Glossary defines terms such as GenAI, approved tool, high-risk use, consequential decision and confidential data. Each appears in the draft only if the user picks it.